# On-call runbook: alerts from a service that calls Claude Opus 5.5 in fast mode

**Scope.** The service sends Messages API requests to `claude-opus-5-5` with `speed: "fast"`, the option that runs the same model at up to 2.5x higher output tokens per second.

**1. Classify what came back.** A request that ran fast on a supported model shows `"fast"` in `usage.speed`. A model without fast mode support returns an error, so look for a recent change to the model ID. Claude Opus 4.6 with the `fast-mode-2026-02-01` beta header is the special case: on the Claude API it succeeds at standard speed. A `429` or `529` means the request exceeded fast mode's rate limits, ramp limits, or capacity.

**2. For a brief run of `429`s, let the SDK work.** By default, the Anthropic SDK pauses for the delay given in the `retry-after` header and tries again, at most twice. Tokens under a fast mode rate limit replenish continuously, so that delay is typically short and requests succeed once capacity is available.

**3. If users shouldn't wait, degrade.** Catch the rate limit error and resend the request without `speed: "fast"`. Traffic that goes through Claude in Microsoft Foundry needs a different move, because the deployment sets the speed there: redirect from the `claude-opus-5-5-fast` deployment to a deployment of the standard model, `claude-opus-5-5`.

**4. Expect cache misses after degrading.** The prompt cache, which reuses a prompt prefix that was already processed, isn't shared between speeds. A prefix cached by fast requests is unavailable to the standard-speed fallback, so a miss at that moment is normal and needs no separate alert.